**Q: Is there a ceiling on OpenTelemetry destinations in Claude Platform? I assumed that parking unused ones as Disabled keeps them off the books.**

There is a ceiling, and disabled destinations aren't exempt from it. A destination is the setting that tells the Claude API which OTLP endpoint should receive your spans and how to authenticate with it. Each organization can have 10 of them, whether they are enabled or disabled. An organization with four enabled destinations and six disabled ones has therefore reached the cap.

The cap applies to the organization, not to each workspace. One destination can cover many workspaces through its **All**, **Selected** or **All except** option, so a separate destination for every workspace isn't needed.